Defining who does what, how problems are approached and how much effort gets budgeted is what peer agents need in order to collaborate successfully, rather than strict instructions. Builders must also stop tasks from bouncing between agents indefinitely and put robust mechanisms in place for resolving conflicts. This advice on collaborative multi-agent systems comes from the chapter on common architecture patterns in Anthropic's "Building Effective AI Agents" guide.